**What knob influences how long Claude Mythos 5.1 reasons before answering, and where does it start?**

The knob is the effort parameter, and for Claude Mythos 5.1 on the Claude API it defaults to `high`.

Effort steers the reasoning but does not fix its length. Claude Mythos 5.1 uses adaptive thinking, a mode in which the model itself decides how much to think, guided by effort. Adaptive thinking is always on for this model, so it applies to every request. It differs from extended thinking, the manual `budget_tokens` mode found on earlier Claude models. Claude Mythos 5.1 is the same model as Claude Fable 5.1, offered only to organizations verified through Anthropic's verification programs.